On Monday morning an engineering manager hears from several teams that none of them can ship. The release tooling reports itself healthy, and the teams share no code.

The deploy-rollout triage reference in Anthropic's On-Call Kit, an example playbook with fictional content, describes this combination. When deploys stop fleet-wide, the deploy system is healthy, and an org-wide policy or admission change happened in the window, it usually means an enforcement layer is rejecting what it used to accept. Enforcement fails closed, so it blocks the deploys instead of letting them through.

The manager's on-call engineer should read the admission log and find the named policy. The next step is routing the issue to the policy owner, with the exact rejection line included.